**Our information is scattered over lots of repos, a tracker and assorted design docs. How is Claude supposed to find the right pieces?**

Connect Claude to the systems a change uses, and do that before you adjust review. That ordering comes from Anthropic's article "The path to an AI-native SDLC" (software development lifecycle), which gives three steps:

1. Choose one real change and list every place that holds information about it, such as repos, the tracker and design documents.
2. Allow Claude to query each of those places under the access rules you have now.
3. Test Claude using questions your senior engineers can answer. When an answer comes back wrong, either fix the tool or remove the old document.